**I want to install commerce-agents and run its tests. Which requirements file do I need, and where are the tests kept?**

In the anthropics/commerce-agents repository, `requirements.txt` installs the seven packages along with their pinned dependencies, and `scripts/install.sh` runs that install. Done by hand, the command is:

```bash
pip install -r requirements.txt
```

For tests and linting you also want `requirements-dev.txt`, which adds pytest and ruff. The tests are found in two places. The root `tests/` folder holds the suites that span packages, covering both roles (the shopping agent and the merchant agent) on all three paths: the Messages API, the Claude Agent SDK and Managed Agents. Each package also keeps a `tests/` folder of its own.